# Architecture decision record: adopt Claude Managed Agents for internal automation

**Context.** The tooling group plans three agents: one drafts release notes, one formats weekly metrics, and one answers ad hoc requests from engineers. The group wants to spend its time defining what the agents do, and nobody wants to own an agent loop in production.

**Decision.** Build all three on Claude Managed Agents. It is hosted, meaning Anthropic runs the agent loop and provisions a sandboxed container per session, while the group supplies the definitions.

**Objects we will maintain.** The product has three:

1. *Agent config.* It holds tools, skills, model and system prompt. It is reusable and versioned. We need three, one for each agent.
2. *Environment config.* It describes the sandbox. The sandbox is not part of the agent config, and an environment config is reusable across agents. Our agents have the same sandbox needs, so one environment config serves all of them.
3. *Session.* This is one run. Drafting the notes for a release is a session, and so is each engineer's request.

**Where tools execute.** Two options exist. One is the sandboxed container that Anthropic provisions for each session. The other is our own worker, which requires a `self_hosted` environment. We choose the provisioned container, because we have no worker that we want to run.

**Consequences.** Changing an agent's system prompt or skills is work on that agent's config and leaves the shared environment config alone. A sandbox change is work on the environment config, and it must be checked against all three agents that use it. If one agent later needs its tools to execute on our own worker, we will give it a `self_hosted` environment.